# The `SpendLimitIncreaseRequest` object in the Claude API

A call to the Claude API's Get Spend Limit Increase Request endpoint, `GET /v1/organizations/spend_limit_increase_requests/{spend_limit_increase_request_id}`, yields a `SpendLimitIncreaseRequest` object. Anthropic's example of a 200 response labels itself with `"type": "spend_limit_increase_request"` and has ten top-level fields: `id`, `actor`, `created_at`, `period`, `resolution`, `resolved_at`, `resolved_by`, `spend_summary`, `status` and `type`.

Several of these are short values. In the example, `status` reads `"approved"` and `period` reads `"daily"`. The `resolution` field is a small object, `{"type": "decision"}`. Both `created_at` and `resolved_at` are timestamp strings written like `"2019-12-27T18:11:19.117Z"`.

Two fields, `actor` and `resolved_by`, share one shape in the example. Each has `type` set to `"user_actor"`, along with a boolean `deleted`, an `email_address`, a `name` and a `user_id`:

```json
{
  "deleted": true,
  "email_address": "email_address",
  "name": "name",
  "type": "user_actor",
  "user_id": "user_01WxYzAbCdEfGhJkMnPqRsTu"
}
```

The remaining large field is `spend_summary`, and it comes with a condition tied to the state of the request. For as long as the spend limit increase request is `pending`, the response includes a live `spend_summary` for the requester, taken at the request's period. The example illustrates the field's layout inside a response whose `status` is `"approved"`, but the guarantee of a live summary is stated for the `pending` state.